A developer hoping for more accurate UI work from Claude Opus 4.6 or Claude Sonnet 4.6 might be tempted to raise `effort` beyond the suggested default of `medium`. With the beta-header `computer_20251124` version of the computer use tool, one level is specifically discouraged. According to Anthropic's internal benchmarking, it raises token cost on those models while accuracy on UI tasks stays no better. The level in question is `max`.